**Cloud versus self-hosted: how fast shared memory propagates**

Cloud and self-hosted Claude Managed Agents environments differ in how quickly one running session sees another's memory change. Cloud sessions, where Anthropic mounts the store as a live FUSE filesystem, see each other's changes almost immediately. Self-hosted sessions work on a downloaded copy that `EnvironmentWorker`, the Python, TypeScript or Go SDK worker, syncs on an interval. A write there becomes visible to a second running session only after both sessions have synced, which typically takes well under a minute.